**Changing Claude Code settings from a phone or in `-p` mode**

From the Claude mobile app connected through Remote Control, or in non-interactive mode started with `-p`, a Claude Code setting can still be changed. The way to do it is to pass a pair to `/config`, for example `/config model=sonnet`. Certain settings are out of reach of this `key=value` form. Turning on `autoContinueAtUsageLimit`, or any other setting that asks for confirmation in the Settings panel, is something the form cannot do.